Claude Code has no single zero data retention status; the answer changes with how it is accessed. Used with API keys from a Commercial organization, one under Anthropic's Commercial Terms of Service, it is covered by legacy zero data retention (Legacy ZDR). One exemption applies: with metrics logging enabled, productivity data such as usage statistics may be retained. On a consumer plan (Free, Pro, Max, or Ultra), Claude Code is not covered. On Claude Enterprise it is also outside Legacy ZDR and has a separate ZDR offering.